Organization instructions on Claude Team and Enterprise plans need to be consistent with one another. If two of them contradict each other, Claude may not follow either one reliably, so owners should review the instructions as a whole. Regular review matters too: as the organization's needs change, owners should check that each instruction is still relevant, since removing outdated ones keeps Claude's responses focused.